# Scenario: an agent that builds a weekly sales deck on Claude Platform

Consider an agent that looks up sales figures for forty regions and turns them into a PowerPoint presentation. Its run passes through four Claude Platform features.

*Planning.* The agent runs on a faster model, the executor. With the advisor tool, the executor can consult a more capable advisor model mid-generation. It might ask for a plan near the start, or for a course correction if the analysis goes in an unhelpful direction.

*Fetching data.* The developer has a tool that returns one region's figures. One model round trip per lookup would add up over forty regions. Programmatic tool calling lets Claude call the developer's tools from code in the code execution container, in place of a round trip for each call.

*Building the slides.* An Agent Skill bundles instructions, metadata and optional scripts into a reusable package, which Claude applies automatically when the task makes it relevant. Skills come in two kinds. Anthropic's pre-built Agent Skills cover PowerPoint, Excel, Word and PDF files, so the slide format is among them. Custom Skills are ones the developer writes and uploads to the workspace, and one of these could hold the company's conventions for naming regions and ordering slides.

*Moving files.* The Files API serves both ends of the run. A reference file such as the year's sales targets is uploaded once, and later weekly requests name it by `file_id`. Files created by skills or by the code execution tool, including the deck, can be downloaded through the same API.